Telling apart how a skill was triggered became possible in Claude Code's OpenTelemetry data with version 2.1.126. A new attribute, `invocation_trigger`, holds `"user-slash"`, `"claude-proactive"` or `"nested-skill"`. In the same release, user-typed slash commands began to fire the event as well. The event that carries the attribute is `claude_code.skill_activated`.